Users of the Sentry autofix quickstart for Claude Managed Agents sign in to Sentry again only after a failed token refresh, because Anthropic handles renewal. Ahead of each session's connection, Anthropic inspects the access token, and if it is expired, trades the refresh token at the token endpoint that the credential records. Both tokens, which belong to the Sentry MCP server, are stored together in the quickstart's Anthropic vault credential.